**Two definitions of a word in the Claude Code prompt**

The interactive prompt in Claude Code follows readline conventions, and its editing shortcuts measure text in two different ways.

The first way is by word. `Alt+B`, `Alt+F`, `Alt+D`, `Option+Delete` and `Ctrl+Backspace` count a run of letters and digits as one word, so punctuation such as `_`, `.` and `/` marks a boundary. With `src/utils/foo.ts` in the prompt, pressing `Alt+B` repeatedly stops the cursor at the start of `ts`, then `foo`, then `utils`, then `src`. Languages written without spaces, such as Chinese or Japanese, are still handled one word at a time.

Three of these shortcuts use the Alt key, and on macOS all three require the terminal to be configured with Option as Meta:

- `Alt+B` moves the cursor back one word.
- `Alt+F` moves it to the end of the current word.
- `Alt+D` deletes to the end of the current word and stores the text for pasting.

When the cursor sits between words, `Alt+F` and `Alt+D` reach the end of the next word instead.

The second way is by whitespace. `Ctrl+W` pays no attention to punctuation and deletes back to the previous whitespace, so a single press removes all of `src/utils/foo.ts` or a whole `--flag=value`. It also stores what it removed. To remove only the previous word, press `Option+Delete` on macOS or `Ctrl+Backspace` on Windows.

These conventions apply in Claude Code v2.1.261 and later. Earlier versions turned them on with the `keybindingFlavor` setting, which is now deprecated and has no effect. The keybindings configuration file has no actions for these shortcuts, so they can't be remapped there.